**Q: All I have is a symptom from a chart note and no code. Which ICD-10 tool comes first, and how do I learn more about a code once I find one?**

`icd10_search_codes` is the primary entry point of the ICD-10 MCP connector. It searches diagnosis codes by clinical description, symptom, condition or partial code, so a symptom is a valid starting input, and so is a fragment of a code. Once a candidate code turns up, `icd10_get_details` returns comprehensive information about that specific code: its description, billability, chapter placement and coding guidance. Both tools are described in the Healthcare MCP Tool Reference for the Prior Authorization Review Skill, which is in Anthropic's anthropics/healthcare GitHub repository.